Capping the effort level for a particular model, or choosing a default model for a team, is done through that team's custom role in a Claude Enterprise organization. The cap is a maximum effort level set per model, while the default model and default effort level are set for the role as a whole; all of these are optional. The same place holds the selection of models the role is allowed to use. That place is the Models tab of the role editor, reached from Organization settings > Roles.